Roughly 3 minutes is how long a tool call can go unclaimed before a self-hosted Claude Managed Agents session pauses. This applies to tools like `bash` that the client doesn't run itself, and such calls ordinarily cause no pause at all. When the pause does happen, the client should stay connected to the session's event stream and wait, since there is nothing for it to respond to. What ends the pause is a result from a worker, the component that serves the session's environment and runs the built-in tools.